On-device image models matter a lot to a birdwatching app, yet its two developers learn about big shifts months late, usually by accident. They want a short weekly write-up of what moved, without designing an agent from nothing.

Field monitor is the Claude Managed Agents quickstart for this job. It tracks a fast-moving technical field: given a topic, it scans software blogs and writes a weekly what-changed brief. The quickstart's console key is `field-monitor`, and the same string appears in the frontmatter of its agent definition, `agent.md`, as the value of `metadata.template`:

```yaml
name: Field monitor
description: Scans software blogs for a topic and writes a weekly what-changed brief.
metadata:
  template: field-monitor
```

The agent runs on `claude-opus-5-6`, and its companion deployment, `Weekly field digest`, schedules it for Mondays.